**Briefing: analysis in the `merchant_agent` package**

*Subject.* The merchant agent in Anthropic's anthropics/commerce-agents repository can be given a tool named `run_analysis`. Four modules of the `merchant_agent` package (`merchant-agent/core`) bear on it.

*When the tool is present.* The agent's tool contracts are kept in a fixed order in `tools/registry.py`. `run_analysis` is conditional: the registry adds it when `enable_analysis` is set. A neighboring file, `tools/presentation.py`, deals with a different group, holding the payload schemas for the three built-in presentation tools. Chips are not defined there; they are in `commerce_common`.

*What the contract contains.* The `run_analysis` contract is defined in `analysis.py`. It covers the delegate's prompt and tools, `check_analysis_sql`, `cap_analysis_table`, and the metrics payload that is derived from an `AnalysisResult`.

*Where the settings are.* Analysis settings and budgets belong to `MerchantAgentConfig` in `config.py`, as do the `enable_*` system switches. The same object also carries guardrail limits, approval, `stage_shows_preview` and grounding lexicons.

*What the backend may add.* `MerchantBackend`, the interface in `backend.py` that a deployment implements, marks three methods as optional. Two have analysis in their names, `execute_analysis_query` and `get_analysis_schema`, and the third is `get_merchant_context`. The methods not marked optional are the 8 reads, the 5 `stage_*` methods, `get_pending_changes`, `apply_change` and `discard_change`.